Being approved for customer-managed encryption keys (CMEK), using them, or having a setup where Anthropic can't exclude them can each block Bundle changes in the Claude Tag API, a beta for Claude Enterprise organizations. The API then won't add repositories or plugins, nor add or update credentials or domain entries, the same set refused under `cmek_operation_unsupported`. Ask your Anthropic account team which changes are open to you. The `400` response describes an organization that "may use customer-managed encryption keys" and has the code `cmek_not_ruled_out`.